Code and specifications enter and leave the Model Context Protocol (MCP) project under the same terms: what contributors submit and what the project releases both use Apache License, Version 2.0, which MCP calls its Project License. Using a different license is possible only as an exception. It has to be an open license, and the MCP Core Maintainers, the group that steers the project's direction, have to approve it, whether for inbound or outbound contributions.